A plain English goal such as "watch for authentication failures" is the input for creating an autonomous monitoring agent with Firetiger from Claude Code. Another example of such a goal is "monitor API routes for errors and slow responses." Agents made this way are always on and can be aimed at any part of a system. The Firetiger plugin exposes this ability through the slash command `/firetiger:create-agent`.